**How much should I trust cost-code totals before billing them to a client matter? I figured Claude classifies the work automatically.**

Claude doesn't classify or verify it. Projects and project tags in Usage and Cost Analytics API reports are self-reported. People pick the claude.ai project in which they do their work, and people choose the tags on that project, such as a `cost_code` of `CC-4410`. Claude makes no check that the work really belongs to that project or tag.

A total therefore reflects where people chose to work and how the project was tagged when the usage occurred. Work done in the wrong project counts toward that project's code, so consider reviewing totals before charging them back. These reports are in beta for Claude Enterprise organizations with access to project tags.